**How Claude's thinking is configured and returned**

Thinking is the Claude API feature that lets Claude reason through a problem before it answers. A request controls it through the `thinking` field. One value of that field does not mean the same thing everywhere, because each model handles each value in its own way. Some models keep thinking off until the request sets `thinking`. A model that has only extended thinking, which is deprecated, rejects adaptive thinking with the message `adaptive thinking is not supported on this model`. To learn which values a model accepts, read `capabilities.thinking.types` from the Models API.

How much of the reasoning a developer sees is a separate setting, `display`, placed inside `thinking`. Its default also varies by model. Many models default to `"omitted"`, which returns thinking blocks that have a signature and no text, while `"summarized"` asks for a readable summary:

```json
{
  "thinking": {
    "type": "adaptive",
    "display": "summarized"
  }
}
```

Using thinking also places limits on the request. Adaptive thinking, for example, takes no token budget, so `budget_tokens` beside it returns a 400 `invalid_request_error`, and the fix is to remove it and set effort.

On the response side, reasoning comes back as content blocks of two kinds, `thinking` and `redacted_thinking`. Four topics cover how an application handles them: their summaries, their signatures, the way they stream, and the way they are returned in later requests. When an assistant turn goes back to the API, it goes exactly as it arrived, with any `redacted_thinking` blocks included.